**Can I keep `forceLoginMethod` in Claude Code managed settings while we move to gateway keys?**

*I figured it's harmless as long as I choose a sensible value.*

Remove it. When Claude Code authenticates to an LLM gateway with a gateway credential, the managed settings must not contain `forceLoginMethod`, `forceLoginOrgUUID`, or `forceLoginGatewayUrl`. The value you choose makes no difference for the first two: if either `forceLoginMethod` or `forceLoginOrgUUID` is present, Claude Code blocks `ANTHROPIC_API_KEY`, `ANTHROPIC_AUTH_TOKEN`, and `apiKeyHelper` at startup. That covers both static-key variables and the helper command that fetches a key, so developers are stopped and can't continue. Take all three forced-login keys out of the managed settings before you distribute the gateway credential.